**The three scoping inputs of `read_page`**

`read_page`, the accessibility-tree reader in the Claude API's browser use tool (`browser_toolset_20260801`), accepts three optional inputs that shape what your application returns.

| Input | Effect |
| --- | --- |
| `filter` | Omitted: every visible element. `"interactive"`: visible interactive elements only. `"all"`: adds elements outside the viewport. |
| `depth` | Caps tree depth; default 15, minimum 1. |
| `ref` | Restricts the read to one element's subtree. |

This input requests only interactive elements, five levels deep:

```json
{ "filter": "interactive", "depth": 5 }
```

The API does not enforce the `depth` minimum, so validate it in your own code.